**Q: How do I find what's still boilerplate in a Claude plugin I already customized?**

Start another customize session and ask Claude:

```
what placeholders are left in this plugin?
```

That shows you what's still generic. To open the session, go to your plugins in Claude, select the plugin, and choose **Edit with Claude** from its menu.

Leftovers are normal. The skills in Anthropic's pre-built plugins begin as generic templates, and a first customize session doesn't have to cover everything. Once you know what remains, tell Claude what to change, supplying your tools, team standards, or reference documents as needed. Save the plugin again afterward so the changes are kept.